**Files must never live in this workspace, period. I've blocked `CreateFile` in IAM for Claude Platform on AWS. Am I done?**

Not quite. Denying `aws-external-anthropic:CreateFile` covers the upload route and nothing else; the remaining file actions are not denied unless the statement lists them. A complete file lockdown adds `GetFile`, `ListFiles` and `DeleteFile`:

```json
{
  "Effect": "Deny",
  "Action": [
    "aws-external-anthropic:CreateFile",
    "aws-external-anthropic:GetFile",
    "aws-external-anthropic:ListFiles",
    "aws-external-anthropic:DeleteFile"
  ],
  "Resource": "arn:aws:aws-external-anthropic:us-west-2:123456789012:workspace/wrkspc_01AbCdEf23GhIj"
}
```

`GetFile` deserves attention, because it authorizes downloading file content as well as reading metadata. Substitute your own workspace ARN, and keep an Allow policy attached for whatever the principal should still do, because a Deny-only policy grants no permissions.